**Q: Experienced CSM here. Usage numbers alone have misled me before. How do I get Claude Cowork to give a balanced health read that's tied to what the customer signed up to achieve?**

Do two things. First, name usage, tickets, NPS and the success plan together in your account health prompt. Claude Cowork then weighs health across product, support, sentiment and goals instead of a single dashboard. Second, keep the success plan and the usage export in the working folder, the folder on your machine that Cowork reads from. With both files there, the health call is measured against the goals you actually agreed with the customer.